**I want a ring-shaped chart showing parts of a whole on my dashboard. Does the build-dashboard skill have a ready pattern for that?**

Yes. The build-dashboard skill, part of the data plugin in Anthropic's GitHub repository anthropics/knowledge-work-plugins, includes a Chart.js helper called `createDoughnutChart(canvasId, labels, data)`. It builds a chart of `type: 'doughnut'` with `cutout: '60%'`, and it sets `responsive: true` and `maintainAspectRatio: false`. Each segment takes its fill from the dashboard's `COLORS` list with `'CC'` appended, and gets a white outline two units wide:

```javascript
datasets: [{
    data: data,
    backgroundColor: COLORS.map(c => c + 'CC'),
    borderColor: '#ffffff',
    borderWidth: 2,
}]
```

The legend appears beside the ring on the right side:

```javascript
legend: {
    position: 'right',
    labels: { usePointStyle: true, padding: 15 }
}
```